"Which organization am I even in?" a developer at a workflow-automation vendor asks. His login covers the organization that serves customers and another one for staff, and he's tempted to flip between them to compare.

Anthropic's Verification Portal shows the current organization's name at the bottom of its sidebar. Clicking the name lets you select another organization.

This vendor offers Enterprise Frontier Safeguards (EFS) to its customers, which makes that click risky. A company that offers EFS to customers must not switch to its internal organization in the portal, and must not open the portal from the internal organization, until that organization is linked to the one that serves customers. Either action can block the link. The developer should read the name in the sidebar and stay in the customer-serving organization. The procedure for getting EFS for an internal organization gives the order to follow.